How far a user was removed determines what happens to that user's Claude API credential. Taking an analyst out of one Claude Platform workspace soon ends the credential's use in that workspace. Taking the analyst out of the organization archives the credential, and a later re-invitation does not bring it back: the returning analyst must create new keys, because archiving is not undone. The key type that follows its user in this way is the personal API key.